Sofia inherited the Claude Admin role at a manufacturer, along with a colleague's homemade spreadsheet tracking which staff polls had gone out, to whom, and how many people replied. It is already out of date.

She can drop the spreadsheet for the Surveys table, found at Analytics > Surveys. Surveys are the short in-product questionnaires that admins send to Claude users, and the table lists every one of them by status: Live, Scheduled, or Closed. Each entry also shows the survey's audience, its window (the period between start and end date), its response count, and its response rate. From that one view Sofia can tell what is running now, what is queued, and how past surveys performed.

The feature is in beta for Enterprise plans and is unavailable during the beta to organizations using customer-managed encryption keys (CMEK).